**Q: My understanding is that for my biggest accounts, Common Room's weekly prep brief looks at everyone attending and not just the main contact. Is that right?**

Yes. The briefing guide for the weekly-prep-brief skill in the partner-built Common Room plugin assigns Full research depth to a strategic account, which it describes as large with high ARR (annual recurring revenue). Its wording for that depth is "Full — account + all attendees", so Claude is told to research the company and every person attending the meeting. Lighter tiers cover fewer people: a routine mid-market customer call covers the key attendee, and a quick small-account check-in covers a single attendee.